**Why PHI belongs in messages and never in the schema**

Prompts and responses are the only place for protected health information (PHI) in a schema-constrained Claude request, because message content is what HIPAA safeguards cover. A JSON schema takes another route: it is compiled into a grammar that is cached separately and lacks the same protections. A `pattern` regular expression, a `const` value, an `enum` value, or a property name must therefore hold no PHI. This is the rule that accompanies HIPAA eligibility for structured outputs.